Two mistakes are worth avoiding when you give the Anthropic Python SDK your own HTTP client. The first is passing one built with the `httpx` package: the SDK runs on `httpx2`, an API-compatible fork, so `http_client` rejects it with a `TypeError`. The second is passing a raw `httpx2.Client` or `httpx2.AsyncClient`, which has the right type but is not the way to ensure that defaults such as timeouts and connection limits are kept. Both are avoided with `DefaultHttpxClient`, or `DefaultAsyncHttpxClient` for async code.

```python
from anthropic import Anthropic, DefaultHttpxClient

client = Anthropic(http_client=DefaultHttpxClient(...))
```